**Q: The project totals are useful, but my manager wants to see who is behind them. Can the results be split by person or team?**

Add `group_by[]` to your Get Chat Project Usage request (`GET /v1/organizations/analytics/apps/chat/projects`, available on Claude Enterprise with a `read:analytics` API key). `group_by[]=user_id` breaks each project out per member, and `group_by[]=rbac_group_id` breaks it out per RBAC group. Those are the only two supported dimensions; anything else returns 400. The parameter takes up to 100 entries.

Each grouped row gains the dimension values you asked for as extra fields, so grouping by member adds `user_id`. Paging works the same as for ungrouped results: follow the `next_page` cursor. Don't send `order_by` or `order` together with `group_by[]`, since that combination returns 400.